**We have services in Java and Go calling Claude, and I'd like to work out which prompts trigger refusals. What should we be logging?**

Record two values for every refusal (a response with `stop_reason` set to `refusal`): the refusal category and `model`. Together they show which prompts and which models produce refusals on the Claude API. The category field is `stop_details.category`, with spelling that varies by SDK language:

| Language | Category field |
|---|---|
| Java, PHP | `stopDetails.category` |
| C#, Go | `StopDetails.Category` |

Your Java service therefore logs `stopDetails.category`, and your Go service logs `StopDetails.Category`. Expect some `null` categories in the logs, because a refusal that maps to no named category has no value there.